Scheduled tasks go on hold, access closes, and the data stays stored: those three things happen to Claude Duet when a paid Claude plan comes to an end. Keeping the data means that a returning subscriber finds it in place. For someone who prefers that Anthropic not retain it, the time to delete Claude Duet data is while the paid plan is still active.